**The question card for a claude.ai connector's MCP task**

A claude.ai connector's MCP task, meaning a long job that the connector's Model Context Protocol server runs itself, can ask you for input while it runs. In a local Claude Code session in the desktop app, the question shows up on a card, and you answer it there. Some sessions can't display the question at all. In that case the desktop app sends the connector's server a request to cancel the task.